**What a reader needs to try a playground entry**

To try an entry from claude-code-playground, Anthropic DevRel's repository of Claude Code setups, skills and demos, a reader needs to know the prerequisites and the procedure. The entry's author supplies the prerequisites as accounts, environment variables and whatever else is required beyond the Dependencies table further down the README. When environment variables exist, a `.env.example` file goes with them. Numbered steps come after these requirements, and the entry template puts both under the heading "Run it".